To take a service away from Claude in Claude Tag entirely, including every credential Claude has for it, begin by checking for bundles. In the **Access from** table on the connector's page, a bundle name in the **Set by** column marks a credential that must be deleted beforehand on that bundle's own page. Once no bundle holds any of the credentials, open the menu at the top of the connector's page and select **Remove connector**.